**Why a Claude apps gateway serves more MCP servers after upgrading**

An administrator who upgrades a Claude apps gateway and finds it serving more managed MCP (Model Context Protocol) servers can trace that to Claude Code 2.1.321 of November 9, 2026. From that version, the servers from every matching policy are added together, including those from a policy whose match is `match: {}`. The gateways affected are those set to the layered policy mode:

```yaml
policy_mode: layered
```